No prompts or responses retained by Anthropic, yet access to a model such as Claude Fable 5.2: that combination is available in beta on Claude Platform to organizations that are eligible. The encrypted record used for safety purposes, called Sealed Safety Data, lands in a bucket the organization itself owns. Anthropic describes the arrangement as Zero Data Retention (ZDR) for Claude's most capable models, and its name is Enterprise Frontier Safeguards (EFS).